**Which addresses do people forget when allowlisting IPs?**

*About to enable IP allowlisting for an organization that uses Claude Managed Agents on the first-party Claude API. Our main app servers are listed. What else?*

IP allowlisting (beta) makes covered endpoints reject unlisted addresses, and three groups are easy to overlook for Claude Managed Agents (beta):

- **Servers that send tool results or approvals.** Without them on the list, sessions waiting for those replies stay paused.
- **Self-hosted sandbox workers and the sandboxes they launch.** If these are missing, sessions can stay queued or stop making progress.
- **People and scripts that stop agents.** From an unlisted address they cannot interrupt a session, so it keeps running.

Add all three groups before an organization admin saves the list.